Four things landed on Marcus's desk in one month at the bicycle-rental app where he leads product. A new initiative arrived with no room for it, fresh customer information changed what mattered most, another team's deliverable slipped, and a newly formed squad had no plan at all. He wondered whether one tool could handle all of them.

These are the four situations named in the description of the roadmap-update skill in Anthropic's Product Management plugin. The skill is meant for adding a new initiative and deciding what moves to make room, shifting priorities after new information comes in, moving timelines because of a dependency slip, and building a Now/Next/Later view from scratch. Now/Next/Later is a format that sorts work into committed, planned and directional groups. For each case, Marcus runs `/roadmap-update` followed by a description of the update.